Daniel, litigation counsel at a retailer, has just had Claude prepare the first preservation notice for a new matter. He needs to find the file and check that the event was recorded.

With `--issue`, the `/legal-hold` skill in Anthropic's claude-for-legal litigation-legal plugin uses the `docx` skill to write the notice into the matter's folder, where `[slug]` is the matter's identifier:

```
~/.claude/plugins/config/claude-for-legal/litigation-legal/matters/[slug]/legal-hold-v1.docx
```

It also appends an entry to `history.md` in the same folder:

```
## [YYYY-MM-DD] — Legal hold issued

Hold issued to [N] custodians: [list].
Scope: [one-line summary].
Next refresh: [YYYY-MM-DD (default issued + 6 months)].
```

The skill shows the draft notice and the log diff and asks for confirmation before writing. It does not send the notice, so Daniel emails the .docx himself per house convention.